The `format` key of `output_config` holds a raw JSON-schema dict when `client.beta.messages.create()` is asked for structured output in the `anthropic` Python SDK 1.x. In 0.x the same dict was given directly as `output_format=`, a parameter this method no longer has. `Order` below is a Pydantic model that supplies the schema.

```python
# 0.x
client.beta.messages.create(..., output_format={"type": "json_schema", "schema": Order.model_json_schema()})

# 1.x
client.beta.messages.create(..., output_config={"format": {"type": "json_schema", "schema": Order.model_json_schema()}})
```